# Troubleshooting: Create Workspace Member returns 400 or 403

**Applies to:** the Claude API's beta Create Workspace Member endpoint, `POST /v1/organizations/workspaces/{workspace_id}/members`, which adds a user to a Workspace with a role.

**Symptom:** the call comes back with an error status instead of HTTP 200 and a member object.

**First step:** open the response body and read `error.details.error_code`. That nested field is where this endpoint reports its own error codes. The HTTP status alone does not name the code, so a log line that records only "400" or "403" leaves out the most specific piece of information.

**If the status is 400:** check whether `error.details.error_code` equals `workspace_member_limit_exceeded`. This is the endpoint-specific code that Create Workspace Member pairs with HTTP status 400.

**If the status is 403:** look for `sandbox_egress_restricted` in the same field. Create Workspace Member returns that code with HTTP status 403.

**If neither code is present:** the failure may be one of the general HTTP errors. Any Claude API method can return those, and Create Workspace Member is no exception, so its two named codes are not the complete list of ways a request can fail.

**For scripts and integrations:** record both the status and the value of `error.details.error_code`, branch on the two named codes, and keep a fallback branch for general HTTP errors.